Getting an MP4 file of an animation made in Claude, such as a product walkthrough or an all-hands explainer, takes two actions. First click "Export," then pick MP4 as the format. This is the download path for animations created with Claude Motion, the beta feature that turns content into short animations for users on Team and Enterprise plans.